**The `instance` field and your own `mcp.server.Server`**

The `instance` field of `McpSdkServerConfig`, the Python Agent SDK's configuration for an in-process MCP server, accepts an `mcp.server.Server` object that you built yourself. In that case you write the dict by hand and set all three of its fields: `type` as `"sdk"`, a `name`, and `instance` pointing at your object. None of the three can be left out.

```python
# my_server is your own mcp.server.Server object
config = {
    "type": "sdk",
    "name": "inventory",
    "instance": my_server,
}
```